Tomás signs every commit with a key held in his SSH agent. When Claude commits for him on his Mac, signing fails, though the same command works in his own terminal.

In Code sessions of Claude Desktop on Claude for Government, a command inside the shell sandbox cannot reach a local agent through a socket. That includes git signing with an SSH agent or a hardware-backed key manager. On macOS, Tomás can list the agent's socket path under `sandbox.network.allowUnixSockets` in his Claude Code settings file. The command then reaches the agent and remains sandboxed.

There is a cost to weigh first. After the socket is listed, every sandboxed command in his Code sessions can ask the agent to sign or authenticate, so access is not limited to git commits.